**Decision Guide: Fetching or Deleting an Existing Item in the Beta Skills API**

The Claude API's beta Skills API has five endpoints that act on one existing skill or one existing skill version. Choosing among them depends on the target and on the action. In the paths below, `{skill_id}` identifies a skill and `{version}` identifies one version of it.

**If you want to retrieve the skill itself,** call Get Skill with GET `/v1/skills/{skill_id}`.

**If you want to retrieve one particular version,** call Get Skill Version with GET `/v1/skills/{skill_id}/versions/{version}`.

**If you want a version's content as a file,** call Download Skill Version Content with GET `/v1/skills/{skill_id}/versions/{version}/content`. The download arrives as a zip archive. This path names a version as well as a skill, so both identifiers are needed.

**If you want to remove the skill,** call Delete Skill with DELETE `/v1/skills/{skill_id}`.

**If you want to remove one version,** call Delete Skill Version with DELETE `/v1/skills/{skill_id}/versions/{version}`.

Two pairs of these endpoints look alike. Get Skill Version and Download Skill Version Content are both GET requests on a version, and the trailing `/content` segment is what selects the zip download. Delete Skill and Delete Skill Version both use the DELETE method, and they differ in where the path stops: ending at `{skill_id}` targets the skill, while continuing through `/versions/{version}` targets that single version.

```
GET    /v1/skills/{skill_id}
DELETE /v1/skills/{skill_id}
GET    /v1/skills/{skill_id}/versions/{version}
DELETE /v1/skills/{skill_id}/versions/{version}
GET    /v1/skills/{skill_id}/versions/{version}/content
```